**Could someone show me a complete curl command for removing a block on connector requests? I'd like to try it from the terminal before scripting anything.**

This calls the Delete Connector Request Block endpoint of the Claude API's Connectors API, a beta for Claude Enterprise organizations:

```bash
curl https://api.anthropic.com/v1/organizations/connector_request_blocks/$DIRECTORY_CONNECTOR_ID \
    -X DELETE \
    -H 'anthropic-version: 2026-10-21' \
    -H 'anthropic-beta: ce-connectors-2026-09-16' \
    -H "Authorization: Bearer $ANTHROPIC_API_KEY"
```

Set `DIRECTORY_CONNECTOR_ID` to the connector's `mcpd_`-prefixed directory ID, and set `ANTHROPIC_API_KEY` to an Admin API key with the `write:connector_requests` scope. Keep the `anthropic-beta` line, since the request returns `404` without it. Once the call succeeds, members can ask for the connector again, but the connector is not enabled.